Watching Claude's replies while testing a two-way Claude Code channel does not require a chat platform. A Bun server in TypeScript can keep a set of listeners and write each reply to them as Server-Sent Events:

```ts
const listeners = new Set<(chunk: string) => void>()
function send(text: string) {
  const chunk = text.split('\n').map(l => `data: ${l}\n`).join('') + '\n'
  for (const emit of listeners) emit(chunk)
}
```

Listeners such as `curl -N` attach through `GET /events`, which responds with `Content-Type: text/event-stream` and `Cache-Control: no-cache`. An actual chat bridge replaces this broadcast with a POST to its platform. Team and Enterprise organizations must opt in before using channels, which remain a research preview.